**Knowing when you have read every review case**

An empty or short page from the Claude API's beta List Review Cases endpoint does not mean the list is finished. The only end signal is a null `next_page` in the response. Until then, pass that value back as the opaque `page` cursor and repeat the filters and sort order unchanged, since the cursor works with nothing else. Pages hold 20 cases unless you choose a size between 1 and 100 through `limit`.

```bash
curl -G https://api.anthropic.com/v1/compliance/review/cases \
    --data-urlencode 'status=open' \
    --data-urlencode "page=$NEXT_PAGE" \
    -H 'anthropic-version: 2026-10-21' \
    -H "Authorization: Bearer $ANTHROPIC_API_KEY"
```